Plan mode in Claude Code can use auto mode's checks, and when it does, it shares their limits. In a session without the server's checks, plan mode shows the same approval prompts or denials that auto mode shows there from February 16, 2027. Switching permission modes avoids them. For non-interactive `-p` runs and Agent SDK runs, `dontAsk` mode combined with allow rules is an option.